**My agent sits idle until Claude's entire reply arrives, and only then clicks anything. Is that fixed behavior?**

It's the default, and you can change it. The tool runner in the Python and TypeScript SDKs, which drives the agentic loop, normally holds a turn's calls until Claude's response ends. For the browser and computer toolsets (both in beta), an option called early start lets a call begin while the response is still streaming.

Weigh the risk first, because a call that has started is irreversible. Suppose a click starts and the response then hits `max_tokens`, or your loop exits early. The click still happens in the browser or on the desktop, and Claude never reads its result.